**Finding an endpoint in registry text**

To locate a trial's efficacy measure in registry outcome text, the Clinical Trial Forecast skill (anthropics/life-sciences) records 5-10 words or phrases as `keywords`. Next to them are a `label`, a `description` of the measure used to judge both the trial and its precedents, and `typical_timepoint_weeks`, given as a number or as null. These four items make up `key_endpoint`. It sits with `name`, `aliases` and the enrolled population, `reference_population`, inside the `indication` field of the skill's configuration file, `project.json`.